"Free wins" and "tradeoffs" label the two groups into which Claude API cost levers are sorted. A free win cuts the amount paid and leaves output quality where it was. A tradeoff gives up some intelligence in exchange for lower cost. The sequence is part of the method: a project works through the free wins at the start and turns to the tradeoffs only at the end.